Email List Growth - Automations.app is a plugin in the Claude marketplace on claude.com. It bundles 16 skills, each aimed at some part of growing an email list. The listing page offers an "Add to Claude" button for installing it, and that link opens in a new tab. Named skills include content-gate-popups, ebook-lead-magnet-builder and email-list-growth-audit.